**So I found the Zoom QSS endpoint I want and I'm about to start coding. How do I work out which scopes it needs? I was hoping to just reuse whatever I have for another call.**

Look up the specific operation first. The QSS reference in the Zoom plugin for Claude (GitHub repository anthropics/knowledge-work-plugins) notes that scope names are defined per operation and that they frequently use granular scope names. Its advice is to check the Zoom API Hub operation page for the exact scopes before implementation. The reference's own endpoint tables give the method, path, summary and operation ID, and they do not list scopes. For `dashboardMeetingParticipantsQOSSummary`, for example, you would open that operation's API Hub page.